It's a new hire's first week at a ferry operator, and his task is to script calls to the agent that rewrites sailing notices. A platform colleague runs the server, and he doesn't know what to gather before writing code.

Calling the API of self-hosted Claude Managed Agents takes three things. The first is a running server, started with the quickstart stack or deployed on Kubernetes; his colleague has handled that. The second is access to it. Because someone else operates the server, he asks her for its address and for how to authenticate. If the team uses single sign-on, there is a way for developers to log in from a terminal. The third is the `ant` CLI, installed at its latest version. Once the address and credentials are in place, a command such as `ant beta:agents list` reaches the server.